To simplify purchasing, a plant controller proposes one set of supplier requirements for a part that goes to two customers: either everything both ask for, or only what they have in common.

Both options fail, according to the supplier-quote-request skill of the Claude for Manufacturing plugin, which calls these requirements quality clauses. Taking the union quotes the most expensive requirements onto every unit, so the price is wrong and the plant "loses money quietly forever." Taking the intersection sources parts that cannot legally ship to the stricter customer, which the skill describes as "a nonconformance you have manufactured on purpose." Because merging goes wrong in both directions, the skill tells Claude to keep each customer's clause set separate, surface the variation and let the buyer decide.